**Using Stagehand: example prompts**

Stagehand, the browser automation plugin for Claude Code, is used by asking Claude to perform web tasks in plain language. Its marketplace listing gives five example prompts:

- "Go to https://news.ycombinator.com and summarize the top 5 stories"
- "Open my app at localhost:3000 and test the login flow"
- "Extract all product prices from this e-commerce page"
- "Fill out the contact form on example.com with my details"
- "Take a screenshot of the homepage and check if the hero banner is visible"